`<use_creative_backgrounds>` is a prompt block in `FRONTEND_AESTHETICS_GUIDE.md`, from Anthropic's archived `riv2025-long-horizon-coding-agent-demo` repository. Where relevant, it has Claude create distinctive backgrounds that establish atmosphere and avoid plain solid colors. It lists five core techniques:

- Animated CSS gradients
- Layered pseudo-elements for depth
- Geometric patterns using CSS Grid
- SVG patterns for scalable textures
- Parallax effects with fixed positioning